**How to Fetch Client ID Metadata Documents Safely on an MCP Authorization Server**

With OAuth Client ID Metadata Documents, adopted for the Model Context Protocol (MCP) by SEP-991 (created 2025-07-07, Final), an unknown client hands your authorization server a URL as its `client_id` and your server fetches it. That creates a risk of server-side request forgery (SSRF), where a malicious client steers the fetch toward something like a private administration endpoint that your server can reach. The steps below follow the security guidance in SEP-991; the current MCP specification is the authority on requirements.

1. **Authenticate the user first.** Fetch client metadata only once the user has been authenticated.
2. **Validate the URL.** Check the URL and the IP addresses it resolves to before starting the fetch.
3. **Bound each request.** Limit the response size and set a timeout.
4. **Rate limit outbound fetches.** SEP-991 lists this both as an SSRF protection and as a best practice.
5. **Cache the result.** Respect HTTP headers, with a recommended maximum of 24 hours.
6. **Log failures.** Record failed metadata fetches so that you can monitor them.
7. **Show the hostname.** Display the client's hostname prominently to counter phishing, and consider extra warnings when the domain is new, unknown or localhost.

Step 5 also bears on denial of service. Someone might try to use many authorization servers to flood a non-MCP server with metadata fetches, but SEP-991 considers that vector unlikely to attract attackers. Every server in the pool can cache aggressively, and the fetch is not amplified, because the request sent to the target is about as large as the one the attacker had to send.